An engineering manager must decide whether to let a team member spend time in a Model Context Protocol (MCP) community group on organizing long tool lists. She wants to know if the group is still active and what would make it shut down.

The MCP Progressive Disclosure Working Group has the lifecycle status Active Exploration. Its charter names three retirement criteria. The first is that the problem space is resolved, because conventions have been established or the work has been absorbed into other working groups. The second is that participation becomes too thin to maintain momentum. The third is a community consensus that grouping doesn't belong in the scope of the MCP protocol. Her team member would be joining exploratory work, and one possible ending is that the community decides grouping falls outside the protocol.